**How does my device know when a Hardware Buddy folder push starts and finishes?**

Two commands bracket the transfer. In the Hardware Buddy Bluetooth LE protocol, a folder push streams a folder dropped on the Claude desktop app's Hardware Buddy window to your device. The desktop opens with `char_begin`, which carries a `name` and a `total`, and closes with `char_end`. Your device acknowledges (acks) both:

```
desktop:  {"cmd":"char_begin","name":"bufo","total":184320}
device:   {"ack":"char_begin","ok":true}
          ...repeat file/chunk/file_end for each file...
desktop:  {"cmd":"char_end"}
device:   {"ack":"char_end","ok":true}
```

Between those two exchanges, the sequence of `file`, `chunk` and `file_end` commands runs once for every file in the folder.